Bethany Miles is Chief AI Officer at Advantage Solutions, a provider of retail solutions for consumer packaged goods brands and retailers across North America. In Anthropic's case study on the company, she described where Claude Cowork fits in her own work: "For anything that's pulling files, synthesizing, or creating workflows, that's where I use Claude Cowork."